Two offices, a data center, and several staff who work from home all connect to Claude at an accounting-software startup. One developer proposes restricting access to the data center's address today and adding the others next week.

That order risks a lockout. IP allowlisting (beta) covers the entire organization, so any address missing from the list loses access to the covered endpoints, including those for Claude Managed Agents (beta) agents, sessions, and vaults. It loses access to the Claude Console as well.

Do the inventory first. For every network the organization uses, gather the public IPv4 and IPv6 addresses or ranges from which traffic leaves. Treat home and mobile connections with care, since their addresses can change without notice. An organization admin then adds the complete set and saves the allowlist only after everything is entered.